**With `ENABLE_TOOL_SEARCH=auto`, is the threshold measured per MCP server? I have four servers and none of them is big alone.**

The threshold is combined, not per server. Under `auto`, the Claude Agent SDK activates tool search, its on-demand tool loading, when the definitions it can defer reach 10% of the model's context window, and it adds all of those definitions into one total. The total includes each MCP tool from any server that isn't marked `alwaysLoad`, plus the built-in tools that load on demand. Core built-in tools such as Bash, Read, and Edit load upfront and aren't counted. A mod in one of your plugins can also defer a tool or load it upfront, which changes the count. Your four modest servers could therefore cross the threshold together.